**My plan: fingerprint our latest CA, keep that one, and have the older ones revoked on our Claude Enterprise MCP tunnel. We issue our own server certificates. Any flaw?**

One serious flaw: the plan assumes every install uses your latest certificate authority (CA). The CA that counts for an install is the one that signed the `tls.crt` deployed there, and that might not be your newest. If an older CA signed it and gets revoked, requests on that install fail immediately, until an Owner adds the CA again or you replace it.

For each install on release 3.0.0 or later, find the signing CA's `ca.crt` and run this from its directory:

```bash
openssl x509 -in ca.crt -noout -fingerprint -sha256 | cut -d= -f2 | tr -d : | tr A-F a-f
```

Before 3.0.0, get the fingerprint from your Anthropic account team first.